**A Hotmail address that won't sign in**

Ruth organizes her book club from a Hotmail address and uses Claude's Free plan. When she tried to link her inbox, the sign-in ended in an authentication error.

She most likely picked the wrong option. The Microsoft 365 connector has a work or school option and a personal account option, and signing in with a personal account through the work or school option gives an authentication error.

On Free, Pro, Max, and Ultra plans, people can connect a personal Microsoft account, such as an Outlook.com, Hotmail, Live, or MSN account, through the personal account option. Ruth should start again, choose that option, and consent for her own account. The personal account option isn't shown on Team and Enterprise plans.